**Who can't use the `thread` field**

Message threads let the Claude Messages API keep a conversation briefly, so that follow-up requests carry only new messages; the feature is in beta under the header `message-threads-2026-08-12`. Support depends partly on the organization making the call. Organizations with HIPAA readiness enabled are not supported, and neither are organizations with Inference hooks enabled. Either setting is enough. Such organizations send their Messages API requests without `thread`, including the full conversation each turn.